**Two plugins, one file pattern: multi-agent-swarm and ralph-loop compared**

The plugin-settings reference in the plugin-dev toolkit (GitHub repository anthropics/claude-plugins-official) compares two Claude Code plugins that store data in a `.claude/plugin-name.local.md` file. Such a file has YAML frontmatter at the top and free markdown underneath.

| Feature | multi-agent-swarm | ralph-loop |
|---|---|---|
| File | `.claude/multi-agent-swarm.local.md` | `.claude/ralph-loop.local.md` |
| Purpose | Agent coordination state | Loop iteration state |
| Frontmatter | Agent metadata | Loop configuration |
| Body | Task assignment | Prompt to loop |
| Updates | PR number, status | Iteration counter |
| Deletion | Manual or on completion | On loop exit |
| Hook | Stop (notifications) | Stop (loop control) |

Both plugins attach to the Stop hook, but for different ends. The swarm plugin uses it to send notifications, while ralph-loop uses it to control whether its loop continues. Their files also change differently over time. A swarm file records a pull request number and status and stays until someone removes it or the work completes. A ralph-loop file counts iterations and is deleted when the loop exits.

One format can serve both jobs because it carries structured configuration in YAML and freeform content in markdown within the same file. The reference credits the pattern with being simple and human-readable, scoped to each project, friendly to version control because it is gitignored, and easy to parse with standard bash tools. It recommends the pattern for any plugin that needs user-configurable behavior or has to persist state.